When both ends of a creation-time range are supplied for the Claude Platform Compliance API list of sessions run on users' machines, the end has to come after the start. The start is `created_at.gte` or `created_at.gt`, and the end is `created_at.lt` or `created_at.lte`. Identical values pass only with `created_at.gte` and `created_at.lte` together. A bad range produces a 400 such as `created_at.lte must be at or after created_at.gte.` or `created_at.lt must be strictly after created_at.gte.`, which a later end or a dropped bound fixes. This check belongs to `GET /v1/compliance/apps/sessions/local`.